`hello` is the only tool of the sample Python MCP server in the MCP tunnels quickstart (Claude Platform, research preview). It takes `name`, a string defaulting to `"world"`, and returns a greeting. The file `hello_server.py` registers it with `@mcp.tool()` and serves stateless `streamable-http` on `0.0.0.0`, port 9000:

```python
from mcp.server import MCPServer

mcp = MCPServer("hello-server")


@mcp.tool()
def hello(name: str = "world") -> str:
    """Say hello to someone."""
    return f"Hello, {name}!"


if __name__ == "__main__":
    mcp.run(transport="streamable-http", host="0.0.0.0", port=9000, stateless_http=True)
```